The data-context-extractor skill belongs to the Data Analyst plugin in Anthropic's GitHub repository anthropics/knowledge-work-plugins. It is a meta-skill, meaning its output is another skill: it draws company-specific "tribal knowledge" out of analysts and turns it into a tailored data analysis skill. Its intended users are data analysts who want Claude to understand their own company's data warehouse, terminology, metric definitions and common query patterns.